# Design note: rewriting provider errors in an LLM gateway for Claude Desktop on 3P

**Proposal considered.** Replace every provider error with a uniform gateway-written message and return it as `400` or `422`.

**Behavior in Claude Desktop 18.19841.1 or later.** When a refused request carries thinking blocks and the answer is a `400` or `422` with only gateway text, the session can make two further attempts. The first repeats the request unchanged, and the second leaves out the earlier thinking blocks. This holds on any model and regardless of an `x-should-retry: false` on the response. A rewritten too-long error qualifies, and so does a content-filter refusal that lacks the `dlp_request_denied` code.

**Effect on the gateway.** Both attempts pass through it. The second is recognizable because its `messages` contain no `thinking` or `redacted_thinking` blocks. Refusing a later message can produce two more.

**Effect on users.** If all requests for a message are refused this way, the error is shown, and it can close with `If other sessions work and this one keeps failing, start a new session.`

**Effect on preserved thinking.** On models with preserved thinking, the provider can reject thinking blocks whose preceding content has changed. With that rejection rewritten in gateway text, the user sees only the reply if one of the extra attempts succeeds, but the session doesn't make those attempts in every case. A milder variant, changing the status to `422` while retaining the provider's message, lets the session remove the earlier thinking blocks and retry, again with only the reply visible. That variant still fails on versions before 18.19841.1.

**Decision.** The proposal is declined. The gateway forwards the provider's status code and error body unchanged.